Standard data retention (30 days) is the setting that opens customer-managed encryption keys (CMEK) to a Legacy ZDR organization on Claude Platform. Legacy ZDR means legacy zero data retention. You switch a chosen workspace to Standard data retention and use your key there, and the organization's remaining workspaces stay on Legacy ZDR. The change can't be undone in place: after the key is attached, retention can't be turned off again in that workspace.